At an auction house, an agent writes catalog entries and then reviews them in the same conversation. The developer distrusts that review, since the author and the reviewer share all the same context.

Outcomes in Claude Managed Agents (beta) split the two roles. An outcome is a task paired with a rubric, a Markdown list of criteria, and is sent as a `user.define_outcome` event. The working agent produces the catalog but does not judge it. A separate grader, running in its own independent context window, scores every iteration against the rubric. It reports the gaps back to the agent criterion by criterion, and the agent revises from that feedback.

Each criterion is scored independently, so "every lot lists its dimensions in centimeters" works better than "entries read well". On the event stream, `span.outcome_evaluation_end` marks each finished grading pass, with a `result` and an `explanation`.